A technical writer is drafting install instructions for a plugin in the `docs-team` catalog. She finds two names: the plugin's own `plugin.json` manifest says `style-checker`, while the catalog lists it as `prose-lint`. Which one should readers type?

In Claude Code, the name in the catalog wins. Users type the `name` of the plugin entry in `marketplace.json`, the file that defines the marketplace, before the `@` when they install. That holds even when `plugin.json` sets a different `name`. Her instructions should therefore use `prose-lint@docs-team`.

If she proposes a new entry name, it has to follow the character rules: letters, digits, `.`, `_`, and `-` only, beginning with a letter or digit. A name such as `Prose Lint` contains a space, so `claude plugin validate` fails it, and Claude Code can't install a plugin named that way.